**Q: We haven't set up a style guide anywhere yet. I assume the brand check in Anthropic's Marketing plugin won't work until we do?**

It still works, but the review is different. The `/brand-review` command reviews draft content against a brand's voice, style guide and messaging pillars. You run it and paste the draft:

```
> /brand-review
[paste your draft content]
```

If the brand style guide is configured in local settings, the plugin's README says Claude checks the content against voice, tone, terminology and messaging pillars. If it is not configured, Claude either asks about your guidelines or provides a generic review for clarity, consistency and professionalism.